**Barcodes, dynamic images and digital signatures in Carbone templates**

Digital signatures, barcodes and dynamic images count as advanced features of the Carbone declarative templating language in the Claude plugin marketplace's description. A person whose template calls for one of these features, or for the language's aggregators, formatters, conditions or loops, is working beyond basic tags. All of these topics fall within the coverage of the Carbone Skill, the official Carbone templating reference offered as a plugin for Claude.